**I turned on the Compliance API toggle for our standalone Console org. How long until it's live, and where's the button for a Compliance Access Key?**

It is already live. When an organization admin of a standalone Claude Console organization turns on the **Compliance API** toggle on the Compliance page (`platform.claude.com/data-controls/compliance`), the change takes effect immediately.

A Compliance Access Key isn't your next step, because those keys are available only to organizations that are part of a Claude Enterprise tenant. A standalone organization on the Claude API creates a new Admin API key (`sk-ant-admin01-...`) instead, on the Admin keys page in the Claude Console. That key reaches the Compliance API's Activity Feed. Store it in a secrets manager, never in source control.